**`eksctl create iamserviceaccount` in the Claude apps gateway EKS setup**

`eksctl create iamserviceaccount` creates the IRSA (IAM Roles for Service Accounts) role through which Claude apps gateway reaches Amazon Bedrock on Amazon EKS. In the AWS example it runs last. Before it, the two policy documents from the example's IAM step, `bedrock-invoke.json` and `secrets-read.json`, become managed policies, and the `claude-gateway` namespace is created:

```bash
BEDROCK_POLICY_ARN="$(aws iam create-policy --policy-name claude-gateway-bedrock-invoke \
  --policy-document file://bedrock-invoke.json --query Policy.Arn --output text)"
SECRETS_POLICY_ARN="$(aws iam create-policy --policy-name claude-gateway-secrets-read \
  --policy-document file://secrets-read.json --query Policy.Arn --output text)"

kubectl create namespace claude-gateway
eksctl create iamserviceaccount --cluster <your-cluster> --region "$AWS_REGION" \
  --namespace claude-gateway --name gateway --role-name claude-gateway \
  --attach-policy-arn "$BEDROCK_POLICY_ARN" \
  --attach-policy-arn "$SECRETS_POLICY_ARN" \
  --approve
```

The secrets policy can be dropped when the pods don't read AWS Secrets Manager themselves.